Imagine a Claude API request where Claude's only tool calls go to `web_search`. The application does not see the search as a task to perform, because the search is run and its output is handed to the model before any response is delivered. Normally the reply that arrives already contains the final answer. That expectation fails if the process halts before completing, most often through a pause. The mechanism doing this work for turns that call only server tools is Anthropic's server-side loop.